**How to order the calls when joining a Zoom Video SDK session on iOS**

These steps follow the Swift join example in the video-sdk skill of the Zoom plugin, a Claude plugin for Zoom integrations. They run inside an `async throws` function that receives `sessionName` and `userName` as strings.

1. **Get a token before anything else.** Ask the token client for one, using the session name and user name, and keep the result.

```swift
let token = try await tokenClient.fetchVideoToken(sessionName: sessionName, userName: userName)
```

2. **Prepare the SDK.** Initialize it with `initParams`, then assign the delegate. In the example, both lines run before the join call.

```swift
try videoSDK.initialize(with: initParams)
videoSDK.delegate = self
```

3. **Join with the token from step 1.** The join call on `videoSDK` takes the session name, the user name and the token.

```swift
try videoSDK.joinSession(
  sessionName: sessionName,
  userName: userName,
  token: token
)
```

4. **Start media, audio first.** The example starts audio through `audioHelper` and then video through `videoHelper`, both after the join call.

```swift
try videoSDK.audioHelper.startAudio()
try videoSDK.videoHelper.startVideo()
```

Step 4 carries a qualification. In the example's code the two media calls sit directly below `videoSDK.joinSession`, but the notes that accompany the example say: "Trigger media start after successful join callback when possible." An app that can respond to the successful join callback should therefore start audio and video at that point.

The example uses `tokenClient`, `videoSDK` and `initParams` without defining them, so they have to exist elsewhere in the app.